**One type for creating, retrieving and listing beta Skills in C#**

Creating, retrieving and listing Skills through the Anthropic C# SDK's beta service used to involve `SkillCreateResponse`, `SkillRetrieveResponse` and `SkillListResponse`. Release 12.44.0, published 2026-08-27, replaced all three with a single Skill object, and it also swapped the `Version*Response` types for `BetaSkillVersion` and `BetaDeletedSkillVersion`. The affected methods are:

```text
client.Beta.Skills.Create()
client.Beta.Skills.Retrieve()
client.Beta.Skills.List()
```

The shared Skill object is named `BetaSkill`, fully qualified as `Anthropic.Models.Beta.Skills.BetaSkill`.